An onboarding script that invites a new hire, adds them to a workspace and lists API keys relies on Admin API endpoints that one platform doesn't provide. Invites, workspace members and API keys are all missing there, along with organization members and rate-limit reports. A dashboard built on the legacy usage report or the legacy cost report has the same problem, since both are absent. The platform lacking these endpoints is Claude Platform on AWS.